**Session handling and preserved thinking**

Session handling decides which stored history is sent with each Claude API request. It can cause preserved thinking failures when a `thinking` block from one conversation is replayed under another, as happens with shared session keys or multiplexed users. On models with preserved thinking (Claude Fable 5.2 and 5.1, Claude Mythos 5.2 and 5.1, Opus 5.5+, Sonnet 5.5+, Claude Haiku 5.5), the block's `signature` records the conversation that produced it, and the API requires the request to match that record.